**Mostly easy traffic with occasional hard cases**

When the bulk of requests to the Claude API are routine and only a handful are difficult, a less expensive model can drive the workload and seek help on the exceptions. The feature for this arrangement is the advisor tool. Before adopting it, check whether some inexpensive indicator can decide when a consult happens. Without one, recognizing the tough cases falls entirely to the cheaper driver.